Website chat and video widgets, native mobile SDK binaries, and call-control or queue APIs each have their own destination in the partner-built Zoom plugin for Claude. Widget embedding leads to `web/SKILL.md`. Native binaries lead to `android/SKILL.md` for Android and `ios/SKILL.md` for iOS. A need for Zoom Contact Center call-control or queue APIs is met by chaining with `rest-api` (`../rest-api/SKILL.md`). These rules come from the routing guardrail of the `build-zoom-contact-center-app` skill.